**Q: We're building a web app on the Zoom Meeting SDK. I've been telling the team that phone users can watch a shared screen but can't present their own. Have I got that right?**

Yes. The browser support reference in the partner-built Zoom plugin for Claude shows that split for the Zoom Meeting SDK for Web. Receiving a screen share works on all six platforms it lists: Chrome, Firefox, Safari, Edge, iOS/iPadOS and Android. Sending one works on the first four (with version conditions on Safari) and not on iOS/iPadOS or Android.

Whiteboards follow the same pattern: every platform can view one, but editing is limited to Chrome, Firefox, Safari and Edge. Giving remote control is also available on those four browsers and missing on iOS/iPadOS and Android.